The 5-minute and 1-hour prompt caches on Claude Sonnet 5 are priced differently at write time. A 5-minute cache write is $2.50 per million tokens (MTok), and a 1-hour cache write is $4 per MTok. Either exceeds the model's $2 per MTok base input price. A cache read on Claude Sonnet 5 goes the other way, at $0.20 per MTok. That read price is specific to this model, because read rates differ across Claude models.